Exceptions to a toolset's default permission policy are written the same way for agent toolset tools and MCP tools in the Claude Managed Agents beta. You supply the tool's name and the policy that it should follow instead. What differs is where the name comes from: an MCP toolset uses whatever the MCP server reports, and the agent toolset uses its available tool names, `bash` among them. Each exception becomes an entry with `name` and `permission_policy` in the toolset's `configs` array (`Configs` in C# and Go).